**So I got the MongoDB MCP server installed, but I never set the environment variables it needs and I'm a bit stuck. Does the MongoDB (Self-Managed MCP) plugin for Claude have anything for people in my spot?**

It does. The plugin includes a skill called `mongodb-mcp-setup`, which guides users through configuring key MongoDB MCP server options. Your situation is one that its Claude marketplace description names directly: the skill is meant for use when a user has the MongoDB MCP server installed but hasn't configured the required environment variables. That server is the self-managed MongoDB MCP Server through which the MongoDB (Self-Managed MCP) plugin connects to a deployment, using your connection string.